**GoodMem plugin: configuring credentials**

GoodMem, a memory plugin for AI agents in the Claude plugin marketplace, needs its credentials configured after installation. One option is to set two environment variables:

```
GOODMEM_BASE_URL
GOODMEM_API_KEY
```

The other option is to say "configure GoodMem" in chat, which sets the same credentials interactively. Either route is available once the plugin has been installed.